A support lead watches colleagues put thumbs-down reactions on an AI agent's Slack posts and wonders how those reactions could ever change what the agent does. Anthropic's August 17, 2026 customer story about ABC Legal, a U.S.-based legal document delivery company, describes one arrangement built on Claude Managed Agents. For agents that collect graded human feedback, ABC Legal splits the work into three roles: an Initial Agent, a Harvester and a Tuner. These are separate agents that share one workspace, environment and credential vault, but each runs on a different schedule. Together they turn Slack messages into versioned, human-approved changes to the agent.

The lead should first check whether anyone grades the output at all. Most of ABC Legal's fleet are single-task runners whose output no one grades, and those agents work alone, without the loop.